main-photo-and-alt-text is a skill in the Bulk Photo & Video Upload for Etsy plugin from the Claude marketplace. It does two things for an Etsy listing: it chooses the main photo, and it writes alt text (image descriptions) for the listing's photos. It is meant for when a seller asks which photo should be first, wants to change the main image, or needs alt text or image descriptions.